**Claude Code v2.1.242 and v2.1.251: effort with thinking off**

Two Claude Code versions changed how effort above `high` is handled when extended thinking is off. Before v2.1.242, the API's own message was displayed:

```text
API Error: 400 output_config.effort 'xhigh' is not supported when thinking is disabled on this model. Use effort 'high' or below, or enable thinking.
```

Before v2.1.251, requests went out at whatever effort level you had set, so Opus 5 rejected every one above `high` with thinking turned off. Claude Code now substitutes effort `high` for models it knows reject the combination, such as Opus 5.